Claude Tag Bundle requests have input rules that the Claude Tag API (beta, Claude Enterprise only) enforces with `400` and no error code. An added plugin entry has to be a plugin ID, a plugins request can't include an unknown field, and a repository entry must match one of the accepted repository entry forms. That status isn't limited to malformed input: it also appears when an operation doesn't apply to the channel, workspace, Bundle or organization. Correct whatever the error message names.